**How many posts a week should I start with? It's just me and an office manager.**

For that setup, the social-content-engine skill in Anthropic's Small Business plugin suggests 3–4 posts a week and 1 email every two weeks. It sets workable starting cadences by the shape of the business:

| Business shape | Workable starting cadence |
|---|---|
| Solo owner, no marketing help | 2 posts a week, 1 email a month |
| Owner plus an office manager | 3–4 posts a week, 1 email every two weeks |
| Has someone on marketing | 5 posts a week, weekly email |

These figures are starting points. The skill's broader advice is to choose a cadence the owner can actually sustain and then hold it.